**QuickBooks lists my employees fine, yet the payroll readiness check claims there are none. Is that just missing data?**

It is a contradiction between two tools, which is a different problem. Trap 7 of the QuickBooks report traps file in Anthropic's Small Business plugin reports that the two calls are answered from different places and can disagree. On one company, in the same minute, `qbo_payroll_get_employees` returned `total_count: 50` while `qbo_payroll_get_company_payroll_readiness` returned `has_employees: false` and `run_payroll_ready: false`. Fifty employees came back, so the data was not thin. The file distinguishes this failure from a payroll source that simply returns nothing, and the plugin's `payroll-prep` skill treats the two differently.